Developers building a plugin for Claude Code may need help writing hooks, connecting Model Context Protocol (MCP) servers, organizing the plugin's structure or publishing it to a marketplace. Anthropic addresses those four topics in one toolkit, which it keeps among its own plugins in the `claude-plugins-official` repository on GitHub. That toolkit is the Plugin Development Toolkit, with the plugin name plugin-dev.